A tabletop game-master bot on Claude Mythos 5.2 lets players reword an earlier move. After one such edit the Claude API answers with a 400: the `thinking` block at `messages.N.content.M` "is bound to a different conversation". The developer wants to rescue the session without adopting a beta.

The error comes from the history-editing check, which fails when the system prompt, tool list, or an earlier message changed since the block was produced. One recovery is done in the app's own code: remove the thinking block named in the error, remove every thinking block after it, and retry once. There is an exception. If the history holds `role: "system"` messages or two messages in a row with the same role, every thinking block must be stripped. A bot that sends two players' moves as consecutive user messages falls under that exception. Afterward, the bot's code should stop editing history.